**Q: Any quick command to print which Claude API credential got picked?**

Yes, the CLI has one:

```bash
ant auth status
```

The Anthropic SDK can take credentials from several places (constructor arguments, `ANTHROPIC_API_KEY` or `ANTHROPIC_AUTH_TOKEN`, profiles and the federation environment variables) and uses the first one in its precedence chain that yields a credential. This command reports the winner. Run it from inside the workload, such as the container or CI job, to learn whether a static API key or Workload Identity Federation is in use. Workload Identity Federation is the option that exchanges a JWT from your identity provider for a short-lived Anthropic token. Inspecting the SDK's debug logs is another way to get the same answer.